"Where can the links that our research agent opens come from?" asks a team lead at a market analysis firm. He wants one place that covers links typed by users, links returned by the firm's own tools and links found through web searches.

The `anthropic_beta_agents` data source of the Anthropic Terraform provider, which is in public beta, reports this for each agent it returns. The object describing which sources contribute URLs that the `web_fetch` tool may fetch is here:

```
items.tools.agent_toolset_20260401.configs.web_fetch.url_sources
```

It holds three read-only attributes. `client_tool_results` covers the results of custom tools, `server_tool_results` covers the results of the `web_search` and `web_fetch` tools, and `user_input` covers URLs in the text of user messages. If `url_sources` itself is null, it was not set, and every source is allowed.